Three things need to be established before an employment policy is written: its subject, its timing and its audience. The trigger might be a legal requirement, an incident, company growth or a gap that someone noticed. The people covered might be every employee, only certain roles, or only certain locations. Claude is directed to work these out in Step 1, "Scope the policy", of the `policy-drafting` skill, which sits in the employment-legal plugin of Anthropic's anthropics/claude-for-legal repository.